To hear directly from financial-firm customers about using Claude in Excel and PowerPoint, viewers can watch an Anthropic webinar offered on demand. Two firms supply its featured speakers. RBC Capital Markets is represented by Endri Mani, its Managing Director & Head of Commercial Innovation. D.E. Shaw is represented by Mikkel Krenchel, whose title is SVP and Co-Head of Generative AI Business Strategy and Transformation. The session is titled "How to transform work with Claude for Excel and Claude for PowerPoint."